# Reading an SSH error in Claude Desktop

An SSH session in Claude Desktop depends on a connection from your computer to a remote machine, and that session can fail to connect or stop later. Either way, Desktop shows a message, and diagnosis starts there. Follow any instructions that the message contains. When it contains none, or it returns after you follow them, look up its meaning using one of two labels: the error's title, or the short reason printed after `Connection failed:`. A message that names your host is looked up with `<host>` in place of that name.

The full error after a failed connection is available in two places. On the error card, select **View details**. Under the **Test connection** button, open **Technical details**.

Some messages match no specific entry, and a general rule sorts them. An error titled `Couldn’t connect to <host>` that mentions a host key is a changed or untrusted host key problem, meaning that Desktop refused the key that a machine presented. The same title with no mention of a host key calls for trying the connection in a terminal. So does `Connection failed:` followed by a short reason, and so does a bare `Connection failed`.

Two situations change the path. `Blocked by policy`, or any message about your organization's settings, goes to your organization's administrator. And if your organization runs Desktop on a third-party provider, such as Amazon Bedrock, some causes and steps are different, so read the separate third-party SSH guide as well.